A bike-share company benchmarks its fleet-rebalancing agent every week, and the developer wants one variable held still: where the model requests are served. The agent lives in Claude Managed Agents, and with nothing set, each request follows the workspace's default geography.

The `inference_geo` key pins the geography that serves an agent's model requests. It belongs inside the object form of `model`:

```json
{
  "name": "Fleet rebalancer",
  "model": {"id": "claude-opus-5-6", "inference_geo": "us"}
}
```

Two values are accepted: `"us"` and `"global"`. Model choice matters, because setting `inference_geo` on a model that doesn't support geographic inference pinning returns a 400. The value must also be permitted by the workspace's allowlist, `allowed_inference_geos`, which is checked when the agent is saved, when a session is created from it, and on every turn that the session serves.